**I generated a key for my own worker machines a day after our last backup. Now that self-hosted Claude Managed Agents is restored from that backup, the key isn't listed. Can I recover it?**

That key is gone, because environment keys created after the backup don't exist in the restored database. Issue a replacement for the same environment with `cma-server-admin mint-key`:

```bash
echo "$ANTHROPIC_API_KEY" | ./cma-server-admin mint-key \
  -base-url http://127.0.0.1:8400 -env env_01595EKxaaTTGwwY3kyXdtbs -key-file -
```

Put your environment's ID after `-env`, and give the new key to those workers so that they can authenticate. Do this while you're correcting records on the restored server, before you start the workers and sandboxes again.